**"Can we teach it our commentators' voice?"**

That request lands on a developer at a cricket-scores app. The editors have saved years of ball-by-ball commentary and would like Claude trained further on it through the API.

What they describe is fine-tuning: additional training of a pretrained language model on new data, so that it starts mimicking that data's patterns and characteristics. The Claude API does not currently offer fine-tuning, so the developer cannot set it up there. A team interested in exploring the option should ask its Anthropic contact.

Two points are worth passing back to the editors. Claude is not a bare language model, since it has already been fine-tuned to be a helpful assistant. And fine-tuning of any model calls for careful consideration of the data and of its potential impact on performance and biases.